On Claude Models on Google Cloud (Anthropic managed), Sealed Safety Data stays in the customer's bucket for a retention period of up to 28 days. The period begins when the request is sent. Sealed Safety Data belongs to Enterprise Frontier Safeguards (EFS), which is in beta, and it contains prompts, responses, and model reasoning encrypted in Anthropic's format. EFS requires that it go to a bucket in the customer's own cloud account.